`CLAUDE_CODE_PROMPT_CACHE_TTL` and `CLAUDE_CODE_SUBAGENT_PROMPT_CACHE_TTL` are Claude Code environment variables that choose the prompt cache TTL (time to live) separately for the main conversation and for requests outside it. Both take precedence over `ENABLE_PROMPT_CACHING_1H`, the variable that requests a 1-hour TTL instead of the default 5 minutes. Setting `FORCE_PROMPT_CACHING_5M` to `1` overrides all three and forces the 5-minute TTL.